# How to Set Up the Kubernetes MCP Server for Claude

The Kubernetes MCP Server is a plugin listed in the Claude plugin marketplace on claude.com. It is an MCP server that connects to a Kubernetes cluster and manages it via kubectl, the command-line tool for working with a cluster. These steps follow the requirements in its marketplace listing.

**Step 1: Install kubectl.** The kubectl program must be installed and present in your PATH.

**Step 2: Prepare a kubeconfig file.** You need a valid kubeconfig file, which is kubectl's configuration file, with contexts configured in it. By default, the server loads kubeconfig from this location:

```
~/.kube/config
```

**Step 3: Have a cluster to connect to.** The server needs access to a Kubernetes cluster that is configured for kubectl. Examples named in the listing are minikube, Rancher Desktop and GKE.

**Step 4 (optional): Install Helm v3.** Helm is the only item that is not mandatory. If you include it, the listing calls for version 3, installed and in your PATH.

**Step 5: Note your current context.** The server connects automatically to your current kubectl context.

**Step 6: Verify the connection.** Ask Claude to list your pods, or ask it to create a test deployment. Either request serves as a check.

**If errors appear:** Open a standard terminal and run this command to see whether you can connect to your cluster without credentials issues:

```
kubectl get pods
```